**Q: My multi-tenant Zoom integration is nearly done. What should I test before calling it finished?**

The guide "Building a SaaS App with Zoom OAuth Integration", in the partner-built Zoom plugin in Anthropic's knowledge-work-plugins repository, has a testing checklist of six items for a SaaS app that uses Zoom User OAuth:

1. The user authorization flow works.
2. Tokens are stored encrypted in the database.
3. Tokens auto-refresh before expiration.
4. Meetings are created successfully via the API.
5. The deauthorization webhook is handled.
6. Refresh token expiration is handled.

The last two items match the guide's edge cases: a user revoking access, and a refresh token that has expired so the user must re-authorize.